Archive a Dream (`POST /v1/dreams/{dream_id}/archive`), part of the Claude API's research-preview Dreams API, accepts three optional headers: `anthropic-version` (a string), `anthropic-beta` (an array of AnthropicBeta values) and `anthropic-workspace-id` (a string). The endpoint hides a dream, an asynchronous job that reorganizes a memory store, from the default list. Anthropic's example requests for it send these two values:

```
anthropic-version: 2026-10-21
anthropic-beta: dreaming-2026-04-21
```